**Q: Am I right that `anthropic_beta_external_storages` works with an empty block, with nothing I have to fill in?**

Yes. The `anthropic_beta_external_storages` data source in the Anthropic Terraform provider has no required arguments, so this is a complete declaration:

```hcl
data "anthropic_beta_external_storages" "all" {}
```

It accepts three optional arguments. `betas` is a list of strings holding extra values for the `anthropic-beta` header. `max_items` is a number that caps how many External Storage items are fetched. `user_profile_ids` is a list of strings that limits results to storage bound to one of the listed user profile IDs. Any of the three can be left out.